Photographers upload captions to a stock-image marketplace, and a Go worker needs each caption reduced to a few typed fields. The developer has a struct ready and wants Claude to fill it, but is unsure which parameter types go with that call.

Passing a struct as the schema for structured outputs is in beta in the Claude Go SDK, so the request is built from beta types throughout: `anthropic.BetaMessageNewParams`, `[]anthropic.BetaMessageParam`, and a message made with `anthropic.NewBetaUserMessage(anthropic.NewBetaTextBlock("..."))`.

```go
type Listing struct {
	Title       string `json:"title"`
	LicenseType string `json:"license_type"`
	HasPeople   bool   `json:"has_people"`
}

var listing Listing
_, err := client.Beta.Messages.New(context.Background(), anthropic.BetaMessageNewParams{
	Model:     anthropic.ModelClaudeOpus5_6,
	MaxTokens: 1024,
	Messages: []anthropic.BetaMessageParam{
		anthropic.NewBetaUserMessage(anthropic.NewBetaTextBlock(caption)),
	},
	OutputConfig: anthropic.BetaOutputConfigParam{
		Format: anthropic.BetaJSONOutputFormatParam{Schema: &listing},
	},
})
```

Each field carries a `json` tag. From this struct the SDK generates and transforms the JSON schema, then unmarshals the response into `listing`. The worker should check `err` afterward.